**The `thinking-binding-controls-2026-08-01` beta header**

`thinking-binding-controls-2026-08-01` is the beta header that the Claude API requires for the setting `thinking.block_binding.prefix_mismatch_behavior`. The setting chooses the outcome for a thinking block that fails the prefix check, the test that the system prompt, tool list and earlier messages before the block are unchanged. Under `"error"`, the request is rejected with a 400 error. Under `"drop_block"`, the invalid blocks are dropped. In the Python SDK, the header is passed as an argument to `client.beta.messages.create`:

```python
betas=["thinking-binding-controls-2026-08-01"]
```